A consulting firm's operations developer is building a governance portal. The wish list includes capping spend, tagging projects, handling plugins and tracking training enrollments. The firm runs both a Claude Console (Claude Platform) organization and a Claude Enterprise (claude.ai) organization, and he needs to know which one each feature can target.

All of these belong to Claude Enterprise. The Admin API endpoints for spend limits, plugins, project tags, Claude Tag and Claude Academy enrollments are available only to Claude Enterprise organizations and are not available to Claude Console.

Two conditions affect the plan. Project tags and Claude Tag are in beta. Claude Academy enrollments are unavailable to Enterprise organizations that have HIPAA readiness enabled, so the training panel depends on that setting. He wires these portal features to the Enterprise organization's Admin API key, under `https://api.anthropic.com/v1/organizations/`.